In one conversation at an accounting practice, Claude produced a file by using a tool. The office's IT lead wants to look up that file's details and then save a copy, and he is unsure which address covers files made by the assistant.

Anthropic's Compliance API gives such files a dedicated pair of endpoints under `generated-files`, identified by `claude_gen_file_id`:

```
GET /v1/compliance/apps/chats/generated-files/{claude_gen_file_id}
GET /v1/compliance/apps/chats/generated-files/{claude_gen_file_id}/content
```

The first, Get Claude-generated file metadata, returns metadata for a file the assistant created via tool use. The second, Download a Claude-generated file, downloads that file's binary content. The IT lead calls the first for the details and the second for his copy. These paths are distinct from `/v1/compliance/apps/chats/files/{claude_file_id}`, which serves files referenced in chat messages.